**Q: My understanding is that the `pdf` skill's SKILL.md in the claude-agent-sdk-demos research agent is self-contained, with form filling and JavaScript libraries all in that one file. Correct?**

No. That SKILL.md, in Anthropic's research-agent demo, covers the essential PDF processing operations using Python libraries (pypdf, pdfplumber and reportlab) and command-line tools such as pdftotext and qpdf. Two other files carry the rest.

For advanced features, JavaScript libraries and detailed examples, the guide points Claude to reference.md. For forms, the instruction is explicit: "If you need to fill out a PDF form, read forms.md and follow its instructions." Merging, splitting, extracting and creating PDFs are shown in SKILL.md itself, while form filling is handled through forms.md.